# Troubleshooting a self-hosted Claude Managed Agents server: requests and repositories

These entries cover problems that arise when code written for Anthropic's hosted Managed Agents service is pointed at a self-hosted Claude Managed Agents server.

## A copied cURL example never reaches my server

The hosted guides' cURL examples have `https://api.anthropic.com` written into the URL. Swap it for `$ANTHROPIC_BASE_URL` before running the command. SDK and `ant` CLI examples need no address edit, provided the terminal has both variables set. For the quickstart stack, set them from the directory that holds `.env`:

```bash
export ANTHROPIC_BASE_URL=http://127.0.0.1:8400
export ANTHROPIC_API_KEY=$(grep '^CMA_SERVER__API_KEY=' .env | cut -d= -f2)
```

## Sending `user.define_outcome` returns `400`

Outcomes, in which a grader checks the work against a rubric, aren't available on a self-hosted server. Send a `user.message` event that describes the task instead.

## The session's repository is missing, and no error appeared

Look at which worker serves the environment. A worker is the process that runs the agent's tools, and a local one started with `ant beta:worker poll` doesn't clone a session's repositories. The session runs without them and the client gets no error. That worker is meant for local experiments only, because it holds the environment key and runs every session's tools in a single process. For anything else, start one container for each session and run `ant beta:worker run` in it.

## The GitHub example needs more setup than the hosted guide shows

Working in a Git repository requires the Git host to be allowed in the server's settings. The example agent in the hosted Accessing GitHub guide needs one more entry: `api.githubcopilot.com` on the server's allowlist for MCP servers.